Adding a member to a workspace, creating an API key, updating account settings and modifying entity access have something in common: each one changes who can reach a resource or how a resource is configured. Anthropic groups actions of this kind together in the audit logs that the Compliance API exposes to Claude Platform admins. The name of the category, as given on March 30, 2026, is "admin and system activities."